**Vetting servers before planning a tunnel**

Does the server use Streamable HTTP as its transport? Does it require OAuth? Does it fit the limits for MCP servers? Three yes answers make a server eligible to be added as a connector. That addition is the final stage of a process that opens with creating a tunnel in claude.ai and continues with deploying the tunnel stack, which is the setup of an MCP tunnel in Claude Enterprise.